A catering company's menu costing tool lives at `/mcp/`, but the developer typed `/mcp` when connecting it to claude.ai. The web framework answers with status 307, pointing to the address with the slash.

The tool is a Model Context Protocol (MCP) server reached through an MCP tunnel in Claude Enterprise. The tunnel's proxy logs `request completed` with the redirect status, and it returns the server's response unchanged. The thing to correct is the connector URL, the address that claude.ai uses for the server.

Whenever the server returns 301, 302, 307, or 308, the connector URL needs the final path, including any trailing slash. Here, the developer makes the URL end in `/mcp/`. These instructions cover a research preview tunnel only when it runs release 3.0.0 or later.